**Which Compliance API calls can come back saying a delete never ran? I'm mapping failure modes before I write the client.**

Two calls can return it, both in the new projects experience: `DELETE /v1/compliance/apps/projects/{project_id}` on a project there, and `DELETE /v1/compliance/apps/chats/files/{claude_file_id}` on one of that project's files. The response is a 503 of type `overloaded_error`, with `deletion_not_run` in `error.details.error_code`.

Your client needs two branches, chosen by the `x-should-retry` response header. A value of `true` calls for retries with exponential backoff, and the condition can last for a while, so expect that it may not clear quickly. A value of `false` means you should stop, because another attempt returns the same response. If the content still needs deleting, contact your Anthropic representative with the `request-id` response header.